**Coordinates in Zoom Layers immersive mode**

Immersive mode, one of the rendering views of the Zoom Apps SDK Layers API (started with `view: 'immersive'`), measures coordinates in CSS pixels relative to the meeting canvas. The partner-built Zoom plugin's Layers API reference, part of Anthropic's knowledge-work-plugins repository, also states that this mode scales automatically for different window sizes.